A team lead at a car-hire business learns that her test set has nothing covering the damage-report and deposit agents working together. She wonders whether the missing test should just be added quietly while the redesign goes ahead.

The skill in Anthropic's single-agent-loop-kit sets a different order. For each chain of agents with no task, each expected break with no task, or a task that does not grade the end of its chain, Claude writes one, or has `/claude-api build-eval` extend the set. It lists the new tasks in `PLAN.md` but does not add them yet. They go into the check-in after the baseline, where the lead sees them. Once she agrees, the new tasks are run on the unchanged system, so each has a baseline row before anything changes.